**Background session reliability in Claude Code 2.1.196**

Background sessions became more reliable in Claude Code 2.1.196. Long-running commands and workflows now survive when the session's process is stopped, restarted or updated. This includes Windows, where background shells are handed off instead of being killed. Background agents improved as well: workers killed by a daemon restart are automatically resumed from where they left off the next time the agents view opens.